RAINN, the Rape, Abuse & Incest National Network, does not place AI in front of survivors and does not use a bot to triage the people who reach out. CTO William Bondurant told Anthropic that the organization's mission is to put a survivor in contact with a trained human. He summed up Claude's place this way: "Everything Claude does at RAINN is on the way to that connection, not in place of it."